**Our `.env` has proxy lines. Can I still replace the setup-created CA on Docker Compose?**

*Claude Enterprise MCP tunnel, no certificate supplied. We added forward proxy settings and a `COMPOSE_PROJECT_NAME`.*

Both are allowed differences. Apart from those lines and your own values, the `setup` service and `.env` must match the reference deployment. On the first host, from the deployment directory, delete the certificate authority (CA) files and run setup right away, pasting the setup token at the prompt:

```bash
sudo rm data/ca.crt data/ca.key
(
  printf 'Setup token: '; read -rs API_TOKEN; echo
  export API_TOKEN
  docker compose run --rm -T -e API_TOKEN setup </dev/null
)
```

A good run ends with `init completed successfully`. The `rm` can't be undone, and the server certificate can't renew until setup passes, so confirm first that the tunnel has room for a new CA.